**`ResultError` and its `data` attribute**

`ResultError` is what the Python Claude Agent SDK raises, from `claude-agent-sdk` 0.2.140 on, for the `Claude Code returned an error result` failure. Its `data` attribute carries the full error result.

```python
try:
    await run_agent()  # your code that uses the SDK
except ResultError as error:
    print(error.data)
```

The TypeScript Claude Agent SDK handles the same failure without a dedicated class: it rejects the message loop with a plain `Error` whose message has the same shape.